Lucia uses Claude Code with her company's Google account. When her access goes stale, she opens another terminal and runs the renewal script her infrastructure team wrote. She would like Claude Code to use that script itself. The setting `gcpAuthRefresh` refreshes Google Cloud credentials with your own command, so she points it at the team's script.

The key can go in any settings file. Lucia chooses her user file, `~/.claude/settings.json`; the project file `.claude/settings.json`, the local file `.claude/settings.local.json`, and the managed settings an organization deploys are also valid. A colleague who works through Bedrock needs a different key, `awsAuthRefresh`, which refreshes expired Bedrock credentials in `.aws` with a command of his own.